**Teaching Claude to call a tool: descriptions first, examples second**

A user-defined tool in the Claude Messages API is an entry in the request's `tools` parameter. Claude decides when and how to call it from what that entry contains, so the `description` field carries real weight. A good description covers four things: what the tool does, when to use it, what data it returns, and what each parameter means. Consider a `get_stock_price` tool whose whole description reads "Gets the stock price for a ticker." and whose `ticker` parameter has only a type. That definition is too brief, and it leaves Claude with many open questions about how the tool behaves and how to use it.

Some tools also benefit from sample inputs. The optional `input_examples` field holds an array of example input objects that show Claude how to use the tool more effectively. It is particularly useful for complex tools, meaning those with nested objects, optional parameters, or format-sensitive inputs.

The examples reach Claude as part of the prompt, next to the tool's schema. There they act as concrete patterns for well-formed calls. From them Claude can see when an optional parameter belongs in a call, which formats values should take, and how a complex input is structured.

Because the examples sit in the prompt, they add input tokens to the request. An example with a few flat values adds about 100 tokens, and one containing nested objects adds about 200. Three flat examples therefore come to roughly 300 extra input tokens.